A volume graph, as the charts reference of the claude-tag-oncall plugin for @Claude Tag defines it, shows the one metric an incident moved over time. Claude is told to plot that metric as a rate and never as a raw cumulative count. The rate can be events/sec, or it can be per-bin, in which case the bin-to-day conversion is stated once in the caption. For counts, the y-axis starts from 0.